**`user_profile_billing_not_authorized` (Claude API error)**

`user_profile_billing_not_authorized` is a Claude API error code returned with HTTP status 403. It has two possible causes. Either the customer that the request's user profile represents has not authorized the caller to bill them, or the authorization that the request's credential uses has ended. The response does not say which applies. A user profile is a platform's registration of an end customer.

```
error_code: "user_profile_billing_not_authorized"
details: UserProfileBillingNotAuthorizedErrorDetails
```